**Worked example: initializing a tracker with an untyped Delaware entity**

Suppose an in-house lawyer uses the entity-compliance skill from Anthropic's corporate-legal plugin (anthropics/claude-for-legal). Her entity table lists two Delaware entities: a parent recorded as a corporation and a subsidiary with no type. The command accepts these arguments:

```
[--init | --report [--days N] | --update [--from-report] | --sweep | --audit | --export [--format csv|table]]
```

She runs:

```
/entity-compliance --init
```

Under the skill's instructions, Claude first loads the `## Entity Management` section (entity table, jurisdictions, registered agent) of `~/.claude/plugins/config/claude-for-legal/corporate-legal/CLAUDE.md`. The tracker it reads and writes is `~/.claude/plugins/config/claude-for-legal/corporate-legal/entities/compliance-tracker.yaml`.

**The parent.** According to the skill, a Delaware corporation (Inc., Corp.) owes two things on March 1. One is an annual report capturing director and officer information. The other is franchise tax, figured under the authorized-shares method or the assumed-par-value capital method, whichever gives the lower amount. The cited basis is 8 Del. C. §§ 501–502, marked to be verified as current.

**The subsidiary.** Here Claude is told to hold off. It should flag the entity as `type_unknown` and ask her to confirm the type before computing either the March 1 or the June 1 deadline. If the subsidiary is an LLC, it has no March 1 annual report. Recording one could raise a spurious "overdue" flag that masks the actual June 1 exposure, or could lead her to treat the corporation rule as universal and miss the June 1 LLC deadline.

Whenever she later updates the tracker, the skill has Claude show a summary of the changes and the next action.